`threads.list` is the Claude Managed Agents call that the Deal Desk solution uses, in `app/api/session/[id]/threads/route.ts`, to list sub-agent threads for the UI's tab row. Each thread's events come through a separate route, `app/api/stream/[id]/thread/[threadId]/route.ts`, which streams `threads.events.*` as server-sent events (SSE). Deal Desk is Anthropic's workshop sample in anthropics/cwc-workshops, where a coordinator agent delegates to four research sub-agents.